**Q: I review charts before they go out, and truncated bar axes are my main complaint. Am I right that the create-viz skill requires bar charts to start at zero?**

A: You are right. Among the accuracy rules in the create-viz skill, part of Anthropic's Data Analyst plugin, the first is that the y-axis starts at zero for bar charts. Three more rules sit alongside it. There should be no misleading axis breaks without clear notation. Scales should stay consistent when panels are being compared. Precision should be appropriate, with the skill specifically saying not to show 10 decimal places. The zero-baseline rule is stated for bar charts in particular.